**When it's obvious which team owns a ticket, the duplicate search can wait until after I've sent it over, can't it?**

Not under the ticket-triage skill in Anthropic's customer-support plugin. One of its best practices reads "Always check for duplicates and known issues before routing", where routing means recommending the team or queue that should handle the ticket. The skill's duplicate detection process searches by symptom, by customer and by product area, and compares the ticket against documented known issues. If a duplicate turns up, the skill says to link the new ticket to the existing one, tell the customer it is a known issue being tracked, and add any new information to the existing ticket. Priority is bumped if the new report adds urgency.